A customer who asks the Tamberwick Home support agent for an exception to the return policy should get a plain answer that the agent can't make one, along with the rule that applies. Tamberwick Home is a made-up company, and its sample rules are a 30-day window from delivery, no returns of final sale items, and no return yet for an undelivered order. The agent is given these rules in order to explain outcomes, since the `start_return` tool enforces them. Both the rules and the no-exceptions instruction come from the `returns` skill in Anthropic's anthropics/single-agent-loop-kit repository.